Priya runs IT at a small logistics software company. Her team tracks its security and compliance work on a dedicated platform, and she wants Claude to work with what is on that platform so she can stop retyping it into conversations.

Her company's platform is Vanta, and the Claude plugin marketplace on claude.com lists a Vanta plugin. It connects Claude to Vanta's security and compliance platform, and the connection runs through the Vanta MCP server, which sits between Claude and the platform. The listing describes the result as bringing the company's trust program directly into Claude.

Priya installs the Vanta plugin and then asks Claude questions in plain language, such as "What's my SOC 2 completion status?" For more detail, the listing points users to the Vanta Help Center.